While reviewing a batch of translated interpreter files, an engineer named Tomás finds that four of them each define their own version of the same value type, and the versions do not fit together.

The Claude Code Migration Kit from Anthropic warns about this outcome in its rulebook template, `templates/RULEBOOK.md`: "An unassigned shared type becomes N incompatible local copies." The template's remedy appears in section 4, on naming and output paths. It requires a home module for every shared type and helper that the translations import. A home module is the canonical owner of that code, and the template's examples are the value union, type-dispatch helpers and repr emulation.

Tomás lists each shared type and helper with its owning module. Because the rulebook is read-only inside any loop, his amendment is applied between batches.